**Planning conversation: one moderation policy across several languages with Claude**

A product lead and an engineer discuss how a travel review site should moderate user posts as it expands abroad.

**Lead:** Reviews will soon arrive in several languages. What does each language cost us in moderation work?

**Engineer:** That depends on the approach. Traditional machine learning typically needs a separate model or an extensive translation process for every supported language. Human moderation means hiring a workforce fluent in each one. Claude is multilingual and can classify content in various languages without separate models or extensive translation, which streamlines moderation for a global customer base.

**Lead:** Our guidelines are complicated. I worry that two similar reviews get different outcomes.

**Engineer:** Consistency is one of the indicators for choosing Claude. Its reasoning lets it interpret complex moderation guidelines and apply them uniformly. That helps all content get fair treatment and reduces the risk of inconsistent or biased decisions, which can undermine user trust.

**Lead:** I also want to tell reviewers why a post came down.

**Engineer:** Claude can generate a detailed, coherent justification for a moderation decision. Such explanations can go to users or to regulators, and the transparency is important for building trust and for accountability.

**Lead:** So three of our needs point the same way.

**Engineer:** Yes. Multilingual support without separate models, consistent policy decisions and interpretable reasoning are each a reason to use a large language model such as Claude over a traditional machine learning or rules-based approach.